The CTO of a twelve-person startup gets a request from her engineers: only she can switch on the Slack assistant for their incident channel. She has half an hour and wants the complete list of what falls to her.

She is the Owner of the company's Claude organization, and the assistant is Claude Tag, @Claude living in Slack channels. According to TAG-SETUP.md in Anthropic's On-Call Kit, five steps at claude.ai/admin-settings/claude-tag are Owner-only:

1. Pair the Slack workspace with the Claude organization.
2. Create Claude Tag's identity and access bundle, meaning its own service-account credentials.
3. Attach connections to the team's tools.
4. Scope the bundle to the on-call channel, and to the workspace if desired.
5. Fund the usage balance and set a spend limit for the pilot.

An Admin could view this setup but not complete it.